**Q: Is there something I can add to Claude Code so it understands my TypeScript code better than plain text search?**

Yes. The Claude plugin marketplace on claude.com lists a plugin called TypeScript LSP, described there as a "TypeScript/JavaScript language server for enhanced code intelligence." A language server is a program that analyzes source code and answers questions about it, such as where a symbol is defined or used. The TypeScript LSP plugin brings those language server capabilities to Claude Code for TypeScript and JavaScript development, so it covers both languages. The features it enables include go-to-definition, find references and real-time error checking.